`axt-verify events FILE` works on events you supply, for example an auditor's sample, your own export or a re-export from the Activity Feed. It proves that each one is still committed in the Access Transparency transparency log (beta) under the current checkpoint, without reading the feed and without touching the state file. Its sibling `axt-verify checkpoint` leaves events aside and performs only two steps: verifying the checkpoint and proving the log grew append-only.